**Acceptable-use policies and MCP tunnels**

Third-party acceptable-use policies, Cloudflare's included, are your organization's to comply with wherever they apply to an MCP tunnel on Claude Platform. Cloudflare provides the outbound transport for this research preview, which links a workspace to private Model Context Protocol (MCP) servers. Your organization is likewise accountable for all content and traffic crossing the tunnel and for adhering to Anthropic's deployment guidance.